**`tool_search_tool_result_error`**

`tool_search_tool_result_error` is the error alternative for the `content` of a `tool_search_tool_result` block in a Claude Messages API (`POST /v1/messages`) response. It includes an `error_message`, which is a string or null, and an `error_code` limited to four values: `invalid_tool_input`, `unavailable`, `too_many_requests`, and `execution_time_exceeded`.

```json
{
  "type": "tool_search_tool_result_error",
  "error_code": "unavailable",
  "error_message": null
}
```